**Before and after: rewriting the system prompt of a voice coding tutor**

A team builds a tutor on the Claude API whose answers are spoken by a text-to-speech engine. The first system prompt was one line:

```text
NEVER use ellipses
```

That line has two gaps. It states a rule without the reason behind it, and it says nothing about who Claude is supposed to be in this product.

The first repair is to explain the rule. Current Claude models (Claude 4.6 and later models and Claude Haiku 4.5) can generalize from an explanation, so the motivation behind an instruction tells Claude more about the goal and helps it give more targeted responses. The more effective wording reads: "Your response will be read aloud by a text-to-speech engine, so never use ellipses since the text-to-speech engine will not know how to pronounce them."

The second repair is a role, meaning a short statement of the part Claude plays. A role in the system prompt focuses Claude's behavior and tone for the use case, and a single sentence is enough to make a difference.

With the Anthropic Python SDK, both repairs go into the `system` parameter of `client.messages.create`, while the learner's question goes into `messages`:

```python
import anthropic

client = anthropic.Anthropic()

message = client.messages.create(
    model="claude-opus-5-6",
    max_tokens=1024,
    system=(
        "You are a helpful coding assistant specializing in Python. "
        "Your response will be read aloud by a text-to-speech engine, so never "
        "use ellipses since the text-to-speech engine will not know how to "
        "pronounce them."
    ),
    messages=[
        {"role": "user", "content": "How do I sort a list of dictionaries by key?"}
    ],
)

print(message.content)
```

The request runs on Claude Opus 5.6 (`claude-opus-5-6`). Its system prompt now opens with the role and follows it with the formatting rule and the reason for that rule.